`--transform 'content.0.text' --raw-output --format auto` turns `ant beta:sessions:events list` in the `ant` CLI into a plain-text reader for a Claude Managed Agents session. The transform selects the text of each message's first block, and only that block. `--raw-output` prints it unquoted, while `--format auto` overrides the interactive explorer that list commands open by default in a terminal.

```bash
ant beta:sessions:events list \
  --session-id session_01JZCh78XvmxJjiXVy3oSi7K \
  --type user.message \
  --type agent.message \
  --transform 'content.0.text' \
  --raw-output \
  --format auto
```